`claude-mythos-5-2` and `claude-fable-5-2` are the model names that select Claude Mythos 5.2 and Claude Fable 5.2 in Messages API code. The first replaces `claude-mythos-5` when leaving Claude Mythos 5, and the second replaces `claude-opus-5` when leaving Claude Opus 5. In Python:

```python
model = "claude-mythos-5"  # Before
model = "claude-mythos-5-2"  # After
```

```python
model = "claude-opus-5"  # Before
model = "claude-fable-5-2"  # After
```

Claude Mythos 5.2 is available only to organizations verified through Anthropic's verification programs, so confirm access before switching to it.